**Mapping Security posture controls to team owners**

*I keep a config file that says which team owns each control from the Compliance API Security posture results. Right now the keys are labels like "Single sign-on (SSO)". Safe long term?*

Switch the keys to each control's `id`. The label you are using is `display_name`, which is English display text, and its wording can change. An `id` never changes and is identical in every organization, so one file serves all the organizations you read:

```json
{
  "sso_enabled": "it-team",
  "directory_sync_enabled": "it-team",
  "allowed_invite_domains": "admin-team",
  "oauth_conditional_access": "integrations-team"
}
```

The team names there are placeholders, while the keys are real control ids. Keep `display_name` for what people see on screen, and read it from the latest response instead of storing a copy.